Late on a Sunday night, a supplier's coordinator is preparing test reports for a product bound for Lotte Homeshopping and isn't sure they are complete. She doesn't have to wait for business hours. Moni, Lotte Homeshopping's AI assistant, powered by Claude through Sendbird, gives partner suppliers 24/7 support. According to Anthropic's enterprise AI transformation guide for retail, Moni handles quality assurance (QA) inquiries, validates test documentation, guides partners through regulatory requirements and provides consistent responses across all interactions. Partners get immediate assistance on compliance questions and documentation requirements instead of navigating complex internal processes. The guide says this makes enterprise-grade guidance accessible to partners of all sizes.